**Adjusting how fast Claude Desktop picks up bootstrap changes**

To make running copies of Claude Desktop look for new settings more or less often than the default 10 minutes, have the bootstrap server (the organization's configuration endpoint) return `configRecheckIntervalMinutes`. To shorten or lengthen the 24-hour default period before a restart is enforced, return `relaunchEnforcementHours`. One exception can explain values that seem to have no effect: on a device whose profile contains nothing but app-behavior keys, the app may read both timing keys solely from that profile and disregard what the server sent.